How long should an application keep waiting after Claude has ended its turn with slow jobs unfinished? Longer than the slowest tool takes, and the application chooses the exact figure. When that time is up, it ends each call that is still running by writing a `failed` result: the job ID first, then any unsent output, then `This tool call was stopped before it finished. Its outcome is unknown.` The work itself is stopped in application code. This is the wait limit for async tools on the Claude Messages API, where slow calls start with `status: "running"`.